**Helpers, plain structs and unions in the Anthropic Go SDK**

Request values for the Claude API take several forms in Go, and knowing which form applies saves guesswork.

*Helper functions* build a value from a short argument list. `anthropic.NewDocumentBlock` is one: it is generic, so a single function serves every kind of document source, and the `MediaType` and `Type` fields are populated without the caller setting them.

A helper does not exist for every case. A developer using the beta method `client.Beta.Messages.New` might look for `NewBetaAssistantMessage` to store Claude's reply in the history, but the Go SDK has no such function. The response converts itself instead:

```go
params.Messages = append(params.Messages, resp.ToParam())
```

*Unions* are structs in which an `Of...` field selects a variant. Context editing and compaction, both beta features, rely on them. The `ContextManagement` field of `anthropic.BetaMessageNewParams` holds an `anthropic.BetaContextManagementConfigParam`, and its `Edits` list has the type `[]anthropic.BetaContextManagementConfigEditUnionParam`. An entry in that list picks its edit through a field such as `OfClearToolUses20250919`.

*Plain structs* take their fields directly, with no variant to choose. The edit that clears old tool results, `BetaClearToolUses20250919EditParam` (which needs the `context-management-2025-06-27` beta), mixes both styles:

| Field | Form | Type |
|---|---|---|
| `Trigger` | union | `anthropic.BetaClearToolUses20250919EditTriggerUnionParam` |
| `Keep` | plain struct | `anthropic.BetaToolUsesKeepParam` |
| `ClearAtLeast` | plain struct | `anthropic.BetaInputTokensClearAtLeastParam` |

In practice, `Keep` is written as `anthropic.BetaToolUsesKeepParam{Value: 3}` with nothing around it, whereas `Trigger` wraps a pointer in a variant field such as `OfInputTokens`.